Sellers on a vintage vinyl storefront keep asking for an assistant on their side of the counter, and buyers want help finding the right pressing. The site's only backend developer has a blank repository and no idea how such assistants are usually structured.

She does not have to begin from nothing. Anthropic's commerce agent guide, one of its production guides to common Claude use cases, covers building from an open-source blueprint. It addresses both kinds of agent: shopping agents, which match the buyers' request, and merchant agents, which match the sellers'. The blueprint runs on the Messages API, the Claude Agent SDK and Claude Managed Agents. Her first step is to read the commerce agent guide and take the blueprint as the base for whichever of the two agents she builds first.